Overnight, a bookstore chain's tagging service sends thousands of blurbs to Claude in bulk. By day, staff upload publisher catalogs and chat about them using several models. The developer has moved the workspace to zero retention with the chain's own bucket and wants to know which parts are included.

Enterprise Frontier Safeguards (EFS), in beta on Claude Platform, covers requests to the Messages API in a workspace configured for EFS, whichever model is called. The daytime chat requests are therefore covered.

Data that Claude Platform features store for their own use is outside EFS, and this holds even when the feature is used within a Messages API request. The catalogs, as Files API uploads, are not covered, and neither are the overnight Batch API results. Code execution containers and Claude Managed Agents sessions are further examples of uncovered data.